**Q: Naming the drawing number should be enough for a requirement citation, right? Anyone can open the print and find the dimension.**

No, the ncr-writeup skill in Anthropic's Claude for Manufacturing plugin asks for more than the document. A requirement citation in a nonconformance report (NCR) consists of four things: the document, the locator inside it, the characteristic, and the stated value. A drawing number supplies only the first. The locator is the pointer to the exact spot, which for a customer drawing means the page, view or datum, and the feature. The skill treats a citation without a locator as not usable, because "it's on the drawing somewhere" sends the next person back to do the work again.